**Adding a value under a project tag key in Rust: which call? And can I rename or remove it afterwards?**

In the Anthropic Rust SDK, values of a project tag key belong to the beta sub-resource `client.beta().organization().apps().project_tag_keys().values()`. Both of its methods use the path `/v1/organizations/apps/project_tag_keys/{project_tag_key_id}/values`.

Add a value with `create(ValueCreateParams)`, a `POST` that returns a `BetaProjectTagValue`. Read the existing values with `list(ValueListParams)`, a `GET` that returns `Page<BetaProjectTagValue>`.

Renaming or removing isn't something this sub-resource offers, because `values()` has no update method and no delete method.